**Porting guide: a project report from Python to other SDKs**

A Python client for Usage and Cost Analytics API reports by project and project tag (beta, header `analytics-usage-cost-2026-08-24`) doesn't translate name for name.

| SDK | Project field | Empty project | Tags field | Empty tags |
| --- | --- | --- | --- | --- |
| Python | `claude_project_id` | `None` | `tags` | `None` |
| Ruby | `claude_project_id` | `nil` | `tags` | `nil` |
| Java | `claudeProjectId` | `Optional.empty()` | `tags` | `Optional.empty()` |
| PHP | `claudeProjectID` | `null` | `tags` | `null` |
| C# | `ClaudeProjectID` | `null` | `Tags` | `null` |
| Go | `ClaudeProjectID` | `""` | `Tags` | `nil` |

Go needs the most care, since its two fields are empty in different ways:

```go
noProject := row.ClaudeProjectID == ""
noTags := row.Tags == nil
```

If the port shows blanks on every row, check whether the grouping survived. The project field is empty throughout unless the request groups by it, and the tags field is empty throughout unless the request groups by a tag.

A retyped tag key fails in two different ways. In the request, grouping by a key that your organization hasn't created returns `400`, so compare it with the tag's name at https://claude.ai/admin-settings/tags. In the code that reads rows, any spelling other than the stored tag key finds no value. Rows show the stored spelling. A `400` whose message states a limit means that the request broke a limit on grouping by project or project tag.

Clients that use a parent organization's key have one more rename. `organization_ids` is `organization_ids[]` in curl, `organizationIds` in Java, `organizationIDs` in PHP, `OrganizationIds` in C# and `OrganizationIDs` in Go. Grouping or filtering by project returns `400` when an organization being read lacks access to project tags, and listing the other organizations in this parameter fixes that. The other rules for parent organizations stay in force.